Projects in Claude use retrieval-augmented generation, abbreviated RAG. With RAG, only relevant content is loaded into the context window, which is the amount of information Claude can work with in a single chat. This lets Claude work with larger amounts of information more efficiently. Because the context window size for a plan is fixed, using projects effectively is one way to maximize the available space.